# How to add caption controls to a Zoom Video SDK web app in React

These steps reproduce the header controls of `LiveTranscription`, the TypeScript component in the live transcription example of the Zoom plugin's video-sdk skill. The plugin is partner-built and lives in the anthropics/knowledge-work-plugins repository. Live transcription must be enabled on the Zoom account and available in the session.

**Declare the component.** Import `VideoClient` and `LiveTranscriptionLanguage` from `@zoom/videosdk`, and accept the props `client: typeof VideoClient` and `isHost: boolean`.

**Find out whether captions are already on.** Get the transcription client from `client`, then seed an `isEnabled` state value inside `useEffect`:

```typescript
const transcriptionClient = client.getLiveTranscriptionClient();

// inside useEffect
const status = transcriptionClient.getLiveTranscriptionStatus();
setIsEnabled(status.isLiveTranscriptionEnabled);
```

**Offer a start button only when needed.** Render it while `isEnabled` is false, and let the boolean payload of the `caption-enable` event update `isEnabled` afterward.

```typescript
const startTranscription = async () => {
  await transcriptionClient.startLiveTranscription();
};

{!isEnabled && (
  <button onClick={startTranscription}>
    Enable Captions
  </button>
)}
```

**Let the user choose a speaking language.** The speaking language tells the system which language the user is speaking. The example's `<select>` lists six `LiveTranscriptionLanguage` values: English, Spanish, French, German, Chinese and Japanese. Its change handler casts the chosen value, saves it in state and passes it to the SDK:

```typescript
const handleLanguageChange = async (e: React.ChangeEvent<HTMLSelectElement>) => {
  const language = e.target.value as LiveTranscriptionLanguage;
  setSpeakingLanguage(language);
  await transcriptionClient.setSpeakingLanguage(language);
};
```

Two similar names appear in that handler. The bare `setSpeakingLanguage` is the React state setter, while `transcriptionClient.setSpeakingLanguage` is the SDK method.